**How should I word my prompt so my Python script can grab the plan from a Claude Agent SDK agent in plan mode?**

Forbid file-saving tools and require the whole plan in the response text inside XML tags. The Claude Cookbook chief of staff notebook, which runs with `permission_mode="plan"` (plan only, no execution) and is configured with `claude-opus-5-5`, includes these lines in its prompt:

```text
1. **DO NOT use the Write tool** - Output your plan directly in your response text
2. **DO NOT save to any files** - I will handle saving the plan myself
3. **Wrap your ENTIRE plan inside `<plan> </plan>` XML tags** in your response
- Do NOT use Write, Edit, or any file-saving tools
```

The `<plan> </plan>` tags make extraction reliable. One warning applies: the agent may still save with the Write tool despite these instructions, so keep fallback code that captures Write tool calls.